**Briefing for advisors: reading a brief when the custodian is offline**

Advisors who run the estate-and-tax-brief skill from Anthropic's Claude for Financial Advisors plugin may not have a live connector to their custodian. Step 4 of the skill, which pulls the household's actual titling and beneficiary data from the custodian, portfolio and alts platforms, provides for that case and also for a custodian that doesn't report an account's beneficiaries.

**What fills the gap.** The skill directs Claude to the portfolio or alts platform, the estate platform's balance sheet, or the advisor. A portfolio platform such as Orion Connect or Addepar consolidates titling across held-away and multi-custodian accounts, which goes beyond what a single custodian shows.

**How a substitute is labeled.** The brief credits each value to whoever returned it. Titling that came from Addepar appears as Addepar's value and is never described as the custodian's record.

**What never fills the gap.** The skill bars inference. An account's type, its name, the plan's intent and the setup of another account are all excluded as grounds for stating titling or a beneficiary. Only a system's answer or the advisor's input counts as actual.

**When a row is pending.** The Connector Placeholder Convention is the skill's handling of data it cannot reach, and in Step 4 it depends on whether the data arrived. If one system is down but another returned the account's titling and beneficiary, the brief shows the value with that system named and no pending marker. If none returned it and the advisor hasn't supplied it, the account's rows carry "— pending [custodian]". Claude states where the data would come from, invites the advisor to paste or upload the household's account list or titling, and goes on to the brief without waiting.